A tool that works with the Compliance API or the Analytics API for a Claude for Government organization uses a read-only key. An organization owner who needs to create such a key, or manage the ones that already exist, does so in the organization admin portal on the page named Admin API keys.